**Briefing: Enterprise Frontier Safeguards beta for companies building on Claude (December 17, 2026)**

Anthropic used the Claude changelog on December 17, 2026 to announce a new option for companies that build products on Claude. Those companies could now offer their eligible customers zero data retention, abbreviated ZDR, with Enterprise Frontier Safeguards, abbreviated EFS. The option became available that same day as a beta. In the changelog, the entry carried the Beta label and was filed under the Security department and the API account type.

**What the customer gets.** The arrangement involves three parties: Anthropic, a company whose product runs on Claude, and that company's customers. According to Anthropic, the eligible customers can get access to its most capable models within the company's products. That access comes with ZDR and with automated safety monitoring, whose stated purpose is to help detect sophisticated misuse.

**Where it ran at announcement.** Four platforms had EFS in beta on December 17, 2026:

- Claude Platform
- Claude Platform on AWS
- Amazon Bedrock
- Claude on Google Cloud

Microsoft Foundry was not among them. Anthropic described support for Foundry as "coming soon" and attached no date to it.

**Limits to keep in view.** The offer was a beta on the day it was announced, and it applied to a company's eligible customers, not to every customer that the company has.